A backup archive from a drone-mapping company turned up in a shared folder that outsiders could open, and it held the signing key behind Claude's connection to the flight-log server. The credential was revoked, lookups stopped working, and a project lead wants it restored "just until Friday."

On a Claude Enterprise MCP tunnel, that request has to be refused. A certificate authority (CA) whose key could be exposed must never be added again. The outage is expected: once a CA is revoked, requests fail immediately on any install that still uses it. Normally an Owner adding the CA again would end the failures, but exposure leaves replacement as the only route.

Possible exposure of a CA's private key is also a reason to respond to a compromise, which archives the tunnel permanently. The company then sets up a new tunnel with new tokens and a new CA.